`tags` and `linkedIssues` are two parameters used with TestDino exploratory testing sessions, and both have a format requirement. In create and update operations, meaning calls to `create_session` and `update_session`, each must be a JSON array. The testdino-sessions skill in the TestDino plugin, found in the anthropics/claude-plugins-community GitHub repository, states this as a requirement with the word "must".